**How long has the stalest job been sitting there?**

Dmitri is the on-call engineer for a travel booking service. A count of waiting jobs in his Claude environment tells him little, because five fresh jobs are fine and one job from hours ago is not. He wants an alert based on age.

The Claude API's beta Get Queue Statistics endpoint, `GET /v1/environments/{environment_id}/work/stats`, supplies the value in its `BetaSelfHostedWorkQueueStats` response. The `oldest_queued_at` field is an RFC 3339 timestamp for the oldest item in the work stream. It covers queued items and also pending ones, meaning those polled but not acknowledged, so the oldest item may already be in a worker's hands.

Dmitri can parse the timestamp and compare it with the current time. His code has to check for null first, since `oldest_queued_at` is null when the stream is empty.